To avoid failed requests when Anthropic retires a Claude model, a team should finish switching every call to a different model before the retirement date arrives. The destination can be the replacement that Anthropic recommends or any other model listed as Active. Thorough testing far ahead of the deadline shows how the newer model handles the team's tasks, and the code change is best made early. This work becomes due when the current model is marked Deprecated, meaning functional but no longer recommended.